**Getting started with Dreams on Google Cloud**

*I'm new here and noticed Dreams routes for Claude Models on Google Cloud (Anthropic managed). Can I just grant myself a role and start calling them?*

A role is only part of it. Dreams is a research preview feature, and you have to request access to it. The IAM side has five permissions:

- `dreams.create`: `POST /v1/dreams`
- `dreams.archive`: `POST /v1/dreams/{dream_id}/archive`
- `dreams.cancel`: `POST /v1/dreams/{dream_id}/cancel`
- `dreams.get`: `GET /v1/dreams/{dream_id}`
- `dreams.list`: `GET /v1/dreams`

Creating, archiving and canceling come with `roles/claude.user` and `roles/claude.admin`. The two read permissions, `dreams.get` and `dreams.list`, are in both of those roles and also in the read-only `roles/claude.viewer`.